**Why a scripted run still follows project instructions**

Aisha, a data engineer, runs Claude Code from a script and is surprised that her hooks fire and the instructions in her CLAUDE.md file shape the answer. She had expected a one-shot command to start blank.

This is how headless mode (also called non-interactive mode) works. On its own, the `-p` flag loads the same context that an interactive session would, including hooks, skills, plugins, MCP servers and the CLAUDE.md file. It removes the interactive UI, not the context.

If Aisha wants her project setup in the script, plain `-p` already provides it. To skip all of it, she adds `--bare`:

```bash
claude --bare -p "summarize the changes in this diff"
```

Bare mode does not use her subscription login, so `ANTHROPIC_API_KEY` must be set first.